A human, not Claude, reviews and sends the reply to a Data Subject Access Request (DSAR) under Anthropic's privacy-legal plugin; Claude's part ends with an unsent draft and a log entry made per the house process. Before that draft exists, the request is classified by type and checked against escalation triggers, and it is routed first if one fires. Identity verification, a walk through the systems list and exemption analysis come next. The plugin's dsar-response skill sets out this sequence.